**Q: What dosing details does Anthropic's clinical-trial-protocol skill put in a drug protocol?**

The skill, which lives in the anthropics/healthcare GitHub repository, handles dosing in its Step 3 intervention subskill (`references/03-protocol-intervention.md`). That subskill tells Claude to specify the following in protocol Section 6.1:

- **Dose amount:** mg/kg or a fixed mg dose.
- **Calculation method** for weight-based doses, including a body surface area (BSA) cap, such as "BSA capped at 2.0 m²", and rounding rules, such as "Round to nearest 10 mg".
- **Route:** IV, PO, SC, IM and so on.
- **Frequency:** for example QD (once daily), BID (twice daily) or Q3W (every 3 weeks).
- **Duration:** the cycle length, such as "One cycle = 21 days", plus the planned number of cycles or duration criteria.